Kwame inherited a very large monorepo and wants all of it audited. He began by handing pieces to a few subagents in Claude Code, the isolated workers that return summaries, but the job is far bigger than a handful of them. He also doesn't want to trust any finding until something else has checked it.

A dynamic workflow fits this job. In Claude Code, a dynamic workflow is a script, written by Claude, that runs many subagents in the background and returns one result. It is the choice in two situations: when the work outgrows a handful of subagents, and when findings should be cross-checked. Kwame has both. His audit can cover the whole codebase, with a second set of agents verifying each finding. Claude writes the script, and Kwame receives a single result.